`inferenceIdpOidc` and `bootstrapOidc` are the two Claude Desktop sign-in settings that work with **Auto-connect with your identity provider** (`oauth.enterpriseManaged`), the no-click sign-in for managed MCP servers in version 20.10192.0 or later. Either one needs `openid`, `profile`, `email`, and `offline_access` in `scopes`. With `inferenceIdpOidc`, set `bearerTokenType` to `access_token`; the gateway then gets the user's access token in place of the ID token, so prepare the gateway first. With `bootstrapOidc`, use a `clientId` of its own, not the one in `inferenceIdpOidc`.